**Troubleshooting regions in Claude Code on Amazon Bedrock**

When Claude Code runs into a region problem on Amazon Bedrock, point it at a supported region through `AWS_REGION`; `us-east-1` is one such region.

```bash
export AWS_REGION=us-east-1
```

For access across regions, inference profiles are worth considering. To find out whether a model is offered where you are connecting, replace `your-region` with your region and run `aws bedrock list-inference-profiles --region your-region`.